**How to read every page of project usage with curl**

This procedure fetches project activity from the Claude API's beta Get Project Usage endpoint, which covers projects in the new projects experience.

1. Check access. The organization must be on a Claude Enterprise plan, and the API key must have the `read:analytics` scope.

2. Make the first call. The key travels as a Bearer token in the `Authorization` header:

```bash
curl https://api.anthropic.com/v1/organizations/analytics/projects \
    -H 'anthropic-version: 2026-10-21' \
    -H "Authorization: Bearer $ANTHROPIC_API_KEY"
```

3. Read the 200 response. It is an object containing `data`, the array of rows, and `next_page`. Each row can carry `project_id`, `project_name`, `project_status`, `created_at`, `created_by` (with `email_address`, `type` set to `user_actor`, and `user_id`), `message_count`, `distinct_session_count`, `distinct_user_count`, `attributed_list_price`, `estimated_overage_spend` and `currency`. Four more fields are optional: `product`, `rbac_group_id`, `rbac_group_name` and `user_id`.

4. Look at `next_page`, which sits at the top level beside `data` and not inside the rows. A string there is an opaque cursor, meaning a token to be sent back as it is and not interpreted. Put it in the `page` query parameter of the next call:

```bash
curl -G https://api.anthropic.com/v1/organizations/analytics/projects \
    --data-urlencode "page=$NEXT_PAGE" \
    -H 'anthropic-version: 2026-10-21' \
    -H "Authorization: Bearer $ANTHROPIC_API_KEY"
```

5. Repeat step 4 until `next_page` comes back null, which means that no results remain. A page holds 100 results by default, and `limit` accepts values from 1 to 1000.